**Stop, wait or run again**

At the end of a round of eval tuning on a Claude-powered app, the loop needs to know what comes next. The stopping condition from the plan is checked. Reaching a check-in interval that the user requested means reporting and waiting. Approaching the budget does not force a cold stop: with the score still rising or an obvious idea untested, the right move is to say so and propose an extension. Absent those cases, another round starts. `/claude-api hillclimb` names this step Decide.